**EFS terms: what acceptance affects**

The Enterprise Frontier Safeguards (EFS) terms, once your organization accepts them, matter in two places. The eligibility list download needs them, along with approval to offer EFS. The **EFS eligible** control in the Claude Console depends on them too, together with the Organization Admin role. When you hold that role, the terms are accepted and **EFS eligible** still doesn't appear, ask your Anthropic account team.